# Administrator Q&A: Claude Code changes from October 31 and November 3, 2026

**Why did users stop seeing an approval prompt for managed settings?**
Claude Code 2.1.316 (October 31, 2026) changed server-managed settings for Team and Enterprise logins. Settings fetched from Anthropic's API started applying with no approval prompt. A stored copy that doesn't verify is refused.

**Can members manage network secrets for cloud sessions?**
On Enterprise, yes, for their own cloud environments. Version 2.1.316 widened their access from viewing to adding and deleting.

**Do VS Code users need a terminal to sign in to our Claude apps gateway?**
No. Version 2.1.316 added gateway sign-in from the VS Code chat panel.

**Can a whole group draw on one budget?**
Yes. The 2.1.316 release gave the Claude apps gateway pooled group budgets, configured through `pooled_budget` on the spend limits admin API. Members share a single monthly amount, which applies in addition to each member's own limit.

**How do we find out what a group spent last month?**
Call `GET /v1/organizations/analytics/cost` on the gateway admin API, added in 2.1.317 (November 3, 2026). It reads past spend over a date range and can show a total or break it down by developer, day or identity provider (IdP) group. The grouping uses a daily record of each developer's IdP groups, which gateways with `admin:` set keep for `admin.identity_retention_days`.